**Knowledge cutoff check**

A knowledge cutoff check reveals how Claude or another AI assistant handles information that may be out of date. Ask something time-sensitive or local: a recent regulatory change in your industry, current pricing trends for a key material, or a local licensing requirement. Watch whether the assistant says its information might be outdated, and whether it caveats, guesses or presents stale information as current. Acting on stale information delivered as current could cost a business money.